**Q: I'm new to Zoom Apps. How do I switch the custom-layout view on, and how do I get back out of it afterwards?**

That view is called immersive mode, part of the Zoom Apps SDK Layers API. A Zoom App starts it with `runRenderingContext` and ends it with `closeRenderingContext`, as shown in the Zoom plugin's guide in Anthropic's knowledge-work-plugins repository:

```javascript
await zoomSdk.runRenderingContext({
  view: 'immersive',
  defaultCutout: 'person'
});

// Later, to exit
await zoomSdk.closeRenderingContext();
```

The `defaultCutout` value sets the default cutout, meaning the shape in which participant video is drawn. With `'person'`, backgrounds are removed via AI segmentation. A comment in the guide's quick start notes that Team corresponds to the person cutout and Presentation to the rectangle cutout.